Amazon Bedrock lets Praxis AI, a maker of virtual teaching assistants for higher education, deliver Claude from within its own AWS infrastructure. CEO David James Clarke IV named four effects of that arrangement: improved middleware performance, faster scaling of the business, enhanced security and decreased costs. Anthropic's case study on Praxis attributes the company's growth to housing all key services within the same AWS cloud instance.